Anyone browsing the Claude plugin marketplace on claude.com for a way to get video out of HTML will find a listing with the tagline "Write HTML, render video." The phrase is HeyGen's own summary of its plugin, which is called HyperFrames. HeyGen is credited as the company that made it, so the description is the partner's claim about its product.